The root-cause buckets of `/claude-api hillclimb` (artifact gap, grader disagreement, harness/infra, structural, variance) are not meant to absorb every failure left when tuning a Claude-powered app against a fixed eval stalls. A failure matching none of the five should stay unassigned, since the misfit is information: for that slice of cases, the artifact being edited may not be the bottleneck. The step to take is offering the user a change of target.